Kenji edits video on the same machine where he writes his automation scripts, and a large render has just filled the drive. Below the Claude Code input box, a warning appears:

```text
Transcript writes are failing (disk full — ENOSPC) · recent messages may not be saved for resume
```

Claude Code saves the conversation transcript to disk as he works, and those writes to the transcript file are now failing. The message names the cause together with the underlying error code, and the code decides the fix:

* `ENOSPC`: free disk space
* `EDQUOT`: raise or clear the disk quota
* `EACCES`, `EPERM`, or `EROFS`: restore write access to the transcript location

Kenji's code is `ENOSPC`, so he deletes old render files to free space. The session itself keeps working while he does so.